**Q: Isn't Cowork just another name for chatting with Claude?**

No. Anthropic's description of Cowork sets it apart from chat, calling it "the mode of Claude that goes beyond chat to delegate real, multi-step work." The emphasis is on delegation: you hand Claude a piece of work that takes several steps. Anthropic's on-demand webinar "Cowork Workshop: Foundations" reflects that framing. Its one-hour session moves from setup to a finished deliverable, and its coverage of a first task includes delegating a piece of work end-to-end after you have installed the desktop app, pointed Claude at a working folder, and connected your tools.